A game studio translates item descriptions with Claude in large asynchronous jobs. On Monday a developer stopped a job midway after spotting a prompt typo. A different job later came back with some lines unanswered even though nobody touched it. He wants to tell the two cases apart and know what they cost.

The Message Batches API labels these outcomes separately. A `canceled` result means the user canceled the batch before that request could be sent to the model, which describes the unsent lines in Monday's job. An `expired` result means the batch reached its 24-hour expiration before the request could be sent to the model, which is one thing to look for in the untouched job.

In both cases the model never received the request, and neither type is billed. He can check each result's `type`, collect the `custom_id` values of the unsent lines, and include them in a new batch.